Turning the reaction "this looks bad" into a number that can be moved is the outcome promised to attendees of one Anthropic-listed session, along with a working eval (evaluation) loop as proof. The session's description locates the difficulty in the kind of output: "Build better evals" is, in its words, "the most repeated advice in AI engineering," and doing so is the hard part when the thing being produced is a slide deck. These claims come from the Code with Claude session description on eval-driven agent development.